If a line in the claude-for-manufacturing plugin starts on path B, adapting a prior part's model, and then falls back to building from the drawing, its geometry estimate shows `C2` and the origin `built_from_drawing`. The estimate reports what actually ran, not what was first planned. The value begins as the intake form's classification and reflects any reclassification made at `rfq-to-quote` step 7, and it is one of `C2`, `C1`, `B`, `A` or `none`. The field holding it is `geometry_path`.